**`sandbox.allowUnsandboxedCommands` in Claude Code**

`sandbox.allowUnsandboxedCommands` governs Claude's requests to run a command outside Bash sandboxing. With the key set to `false`, Claude Code ignores those requests. The setting doesn't make Bash sandboxing a security boundary, since some tools and commands run unsandboxed under a managed policy anyway.

```json
{
  "sandbox": {
    "enabled": true,
    "allowUnsandboxedCommands": false
  }
}
```